**We collect OpenTelemetry events from Claude Code. With Code Mode, do the individual tool calls vanish inside one big script event, or can I still query them?**

They're still visible one by one. In Code Mode, the experimental feature where Claude writes JavaScript that makes tool calls, each call in that code sends `tool_decision` and `tool_result` events to your backend under the tool's usual name, such as `Bash`. To single out calls that came from code, filter for a `tool_use_id` beginning with `repl_` or `toolu_cc_`.

The `REPL` tool, which executes the code, emits its own events, and those carry neither prefix, so that filter leaves them out. Using Code Mode with OpenTelemetry events and metrics on requires Claude Code v2.1.329 or later.